A volunteer who maintains a book club's Flutter app is wiring up the button that ends a member's part in the monthly video discussion. He wonders whether exiting the call is the last thing his code should do.

There is one more action, according to the Zoom plugin, a partner-built Claude plugin in Anthropic's knowledge-work-plugins GitHub repository. The sixth and final step of its recommended lifecycle for Zoom Video SDK integrations in Flutter reads "Leave session and run cleanup." The order is specific: the app calls `leaveSession` first, and cleanup follows it.

Both actions come after the in-session stage, in which the app uses the audio, video, share and chat helpers and handles `EventType` callbacks. To follow the recommendation, the volunteer makes his button call `leaveSession` and then has the app run cleanup as the last part of the flow.